Claude Platform's four tool context approaches sort into two pairs. Tool search and prompt caching both address tool definitions, the schemas describing an agent's tools: tool search loads them on demand, and prompt caching lowers the cost of repeated definitions without shrinking the context. Programmatic tool calling and context editing both address `tool_result` blocks, the outputs that tools return: the first reduces roundtrips by running a chain of calls as one script, and the second removes old results from history. Pick from the pair that matches where the tokens are going.